Putting a participant's video on the page with the Zoom Video SDK for Web should always be done through `attachVideo()`, which takes a user ID and a quality level. The other method, `renderVideo()`, should never be used, because it has been deprecated. This is the critical rule at the top of the video-rendering guide shipped with the Zoom plugin for Claude, a partner-built plugin in the `anthropics/knowledge-work-plugins` repository.

```javascript
const videoElement = await stream.attachVideo(
  currentUser.userId,
  VideoQuality.Video_360P
);
```